**Q: Someone told me a couple of the plugins in anthropics/financial-services come from data vendors, LSEG and S&P Global. True?**

True. The anthropics/financial-services repository includes two partner plugins, and partner-authored plugins are kept under `plugins/partner-built/`.

The lseg plugin adds bond RV (relative value), swap curves, FX carry, options vol and macro-rates monitoring, all on LSEG data. The sp-global plugin adds tear sheets, earnings previews and funding digests on S&P Capital IQ.

Both appear in the list of vertical plugins for Claude for Financial Services, marked as partner, alongside plugins such as investment-banking and equity-research. LSEG and S&P Global are also among the providers of MCP data connectors, and MCP access may require a subscription or API key from the provider.